**Q: Our code rewrites older messages mid-conversation and has never thrown an error on Claude Sonnet 5. Surely that proves it's safe for Claude Sonnet 5.6?**

A clean record there doesn't show that. On Claude Sonnet 5.6, the Messages API applies a prefix check when you return a thinking block, confirming that the system prompt, tools and earlier messages before it are unchanged. Failing it produces a "bound to a different conversation" 400 error by default.

Claude Sonnet 5, Sonnet 4.6, Sonnet 4.5, Sonnet 4 and Haiku 4.5 don't run this check at all. Claude Sonnet 5.5 and Haiku 5.5 might accept the same request that Claude Sonnet 5.6 rejects. Code that works on any of them can still fail after the switch, so remove the edits first and test on Claude Sonnet 5.6 outside a batch.